**The `PermissionRequest` hook**

`PermissionRequest` is the Claude Agent SDK hook to use for sending external notifications when a tool call is waiting for approval. It has a different role from the `canUseTool` callback (`can_use_tool` in Python), which receives Claude's approval request and returns the user's allow or deny decision. An application that wants to send a notice elsewhere about a pending approval does so from this hook.